Midway through converting a payments library to a new language, a reviewer named Jonas notices the same mistake in a third translated file. His instinct is to have it patched there as it was in the first two.

The `code-migration` skill in Anthropic's Claude Code Migration Kit points elsewhere. One of its constant behaviors states: "A failure seen three times is a rule bug". At that point the skill tells Claude to do three things:

1. Stop fixing instances.
2. Queue the amendment to the rulebook, `migration/RULEBOOK.md`.
3. Propose regenerating the slice.

The amendment goes into a queue, and the kit's standing rules make the rulebook read-only inside loops. Regenerating the slice is put forward as a proposal, which Jonas's team can then consider in place of a third one-off patch.